Kwame, a data engineer at an airline, notices that one team is missing from the monitoring dashboard fed by his company's Anthropic organization. He wonders whether that team's workspace was ever attached to the telemetry target, and he wants to check from Python.

The Anthropic Python SDK lists a telemetry destination's workspaces with the beta method `client.beta.organization.telemetry_destinations.workspaces.list(destination_id, **params)`. It calls GET /v1/organizations/telemetry_destinations/{destination_id}/workspaces and returns a `SyncPageCursor[BetaTelemetryDestinationWorkspace]`, a page of the workspaces on that destination. In `list`, `destination_id` is the first argument, unlike in the neighboring `add` and `remove` methods, where it is keyword-only.

```python
attached = client.beta.organization.telemetry_destinations.workspaces.list(
    destination_id
)
```

Kwame runs this with his SDK client as `client` and looks for the team's workspace in the result.